**`inferenceBedrockAwsCliPath`**

`inferenceBedrockAwsCliPath` gives Claude Desktop on 3P the absolute path of the AWS CLI executable, which the app needs in order to run `aws sso login` for an Amazon Bedrock named profile. Set it when the fleet installs the CLI somewhere the app doesn't look, or when every device should use one specific binary. The app's own search covers the launch environment's `PATH`, the user's login-shell `PATH`, and standard install locations such as `/usr/local/bin` and `/opt/homebrew/bin` on macOS.